A driving school is midway through a term, and instructors want every student's practice quiz built the same way until the term ends. Meanwhile the developer keeps refining the Claude quiz writer's prompt for next term, and today's quizzes have started to reflect those edits.

This is the default in Managed Agents (beta) on Claude Platform. After an agent, the saved configuration, is updated, new sessions get the latest version. Only sessions already running keep the version they pinned at creation. The school's code passes the bare string ID, which resolves to the latest.

Holding new sessions on a particular version requires an explicit pin, `{type: "agent", id, version}`. In the Python SDK, with only the `agent` field shown:

```python
session = client.beta.sessions.create(
    agent={"type": "agent", "id": agent_id, "version": term_version},
)
```

`term_version` is the `agent.version` value stored when that configuration was current.